**Removing a standing instruction versus an in-chat instruction in Claude**

A standing instruction, meaning one saved in Claude's Settings, is removed by returning to Settings and deleting it. That deletion does not clear an instruction typed directly into a chat, because the chat still holds it. If a chat was told to answer in tables, undo that inside the chat with a message such as:

```
You can stop answering in tables now. Answer in whatever form suits the question.
```